**`expectedName` in `allowedPluginMarketplaces`**

`expectedName` is a string field of an entry in `allowedPluginMarketplaces`, the managed-configuration key (since version 1.17377.1) that lists plugin marketplaces on the Plugins page of Claude Desktop on 3P (third-party deployments). With the field set, the app rejects the marketplace if the name in its manifest differs from the configured value.

```json
{
  "source": "github",
  "repo": "example-org/plugins",
  "expectedName": "example-plugins"
}
```